**I'm new to this plugin. How does it keep track of which AI uses we allow and which we've ruled out?**

The practice profile written by the cold-start-interview skill of ai-governance-legal (in Anthropic's claude-for-legal repository) includes a use case registry. This table is extracted from the interview, and new use cases are added as they arise. Its columns give the use case, its approval status, conditions or requirements, and the reason for a "Never".

The template's example rows are placeholders: resume screening AI and AI-drafted legal documents appear as "Conditional", and emotion or sentiment detection for HR appears as "Never". Below the table, a separate "Red lines" list records automatic nos that apply regardless of framing, each with its reason.